**An oddly named entry from an old script**

Fatima inherited a mobile app repository whose previous owner generated git settings with a homemade script. She tries to open an isolated session with `claude --worktree`, and Claude Code stops with this error:

```
The repository git config defines a filter driver whose name cannot be neutralized (contains "=" or a newline)
```

A filter driver is a shell command defined in git configuration. When Claude Code creates a worktree, a separate working directory with its own files and branch, it skips the drivers defined in the repository's own config. A driver name containing `=` or a newline can't be neutralized, so creation fails.

Fatima opens the repository's `.git/config` and finds the filter driver whose name has one of those characters. She renames it if the project still needs it, or removes it if not, and then retries the command.